**A delete that waits on a change in the Claude Console**

Some failed deletes of a customer-owned storage record need a policy edit before a retry. If your organization's policy lists the Google Cloud Storage bucket, the Admin API won't delete its External Storage, which is Anthropic's record of that bucket in Enterprise Frontier Safeguards (beta). Open the Claude Console, take the bucket out of the policy, and repeat the request. You can recognize this case by `error.details.error_code`, which is `external_storage_in_workspace_policy`.